Hive inspection advice from a beekeeping supplier's chat assistant reads well, but no answer says which guide it came from. The developer sends the guides to `claude-opus-5-6` as `search_result` blocks, the Messages API content type for citable material, and assumed references were automatic.

Citations on search results are off by default. Each block has to turn them on:

```json
{
  "type": "search_result",
  "source": "https://example.com/guides/spring-inspection",
  "title": "Spring Hive Inspection",
  "content": [{ "type": "text", "text": "Check brood frames first." }],
  "citations": { "enabled": true }
}
```

With that set, `claude-opus-5-6` attaches citation references to the response text blocks that draw on the guide. The setting is all-or-nothing within a request, so enabling it on the inspection guide while leaving it off on the feeding guide produces an error. A prompt that asks for only JSON might yield few or no citations, and Managed Agents `agent.message` events don't include them.